# How to Stream a Zoom Recording into Amazon S3

These steps follow the Recording & Transcription guide of the partner-built Zoom plugin for Claude (anthropics/knowledge-work-plugins). They move a recording file from Zoom directly to S3 as a stream.

**1. Write the uploader.** Import `S3Client` from `@aws-sdk/client-s3` and the `Upload` class from `@aws-sdk/lib-storage`. Give `Upload` four params (`Bucket`, `Key`, `Body` and `ContentType`), then await `upload.done()`.

```javascript
const { S3Client, PutObjectCommand } = require('@aws-sdk/client-s3');
const { Upload } = require('@aws-sdk/lib-storage');

async function uploadToS3(stream, key) {
  const s3 = new S3Client({ region: 'us-east-1' });

  const upload = new Upload({
    client: s3,
    params: {
      Bucket: 'zoom-recordings',
      Key: key,
      Body: stream,
      ContentType: 'video/mp4'
    }
  });

  await upload.done();
  return `s3://zoom-recordings/${key}`;
}
```

**2. Request the file as a stream.** Call `file.download_url` with axios, sending a Bearer token and setting `responseType: 'stream'`. The stream is then available as `response.data`.

**3. Build the object key and upload.** The key names the stored object. It combines the meeting's UUID, the lowercased file type and the file extension.

```javascript
async function archiveToS3(file, meetingUuid) {
  const response = await axios({
    method: 'GET',
    url: file.download_url,
    headers: { 'Authorization': `Bearer ${accessToken}` },
    responseType: 'stream'
  });

  const key = `recordings/${meetingUuid}/${file.file_type.toLowerCase()}.${file.file_extension}`;
  return await uploadToS3(response.data, key);
}
```

**4. Check which file you are sending.** The example fixes `ContentType` at `'video/mp4'`. In the guide's file types reference, MP4 (.mp4) is the video recording, in active speaker or gallery view, while M4A (.m4a) is the audio-only recording. The uploader as written passes the same content type whichever of these files it receives.